**research/iterNN/qNN.json in Clinical Trial Forecast**

`research/iterNN/qNN.json` is where a research answer is stored in a run of Clinical Trial Forecast, a skill in the anthropics/life-sciences repository that forecasts whether a registered clinical trial meets its goal. The answer also exists as `qNN.md`. Beside these sits `qNN.check.json`, which holds the number check. These files come from the skill's research phase, which answers questions from the person's files and re-derives the key numbers.